The Document library is the Python library for OOXML manipulation that the docx skill has Claude use when editing existing Word files. It offers high-level methods for common operations and direct DOM access, meaning access to the document's underlying node tree, for complex scenarios. In a redlining script, which applies tracked changes, the skill (an example in Anthropic's article on creating Skills) has Claude locate nodes with `get_node`, implement the changes, and then call `doc.save()`. Patterns for this are in the "Document Library" part of `ooxml.md`.